A Managed Agents session on Claude Platform can issue custom tool calls, and something has to run the developer's tools in response. Developers working in Go, Python or TypeScript can use a helper in Anthropic's SDK for that job, called the session tool runner. It is a beta capability that covers all models on Claude Platform on AWS and the Claude API. The C#, Java, PHP and Ruby SDKs have the general tool runner but are not among the SDKs listed as having this session version.